The DPA checklist in the compliance-check skill of Anthropic's legal plugin verifies that a Data Processing Agreement has the processor notify the controller of personal data breaches without undue delay. The ideal is within 24-48 hours, and the timing must enable the controller to meet the 72-hour regulatory deadline. Among common DPA issues, the skill flags a breach notification timeline longer than 72 hours because it may prevent timely regulatory notification; its standard position is to require notice within 24-48 hours. The skill is not legal advice.